When everyone in a lab should begin Claude Science chats with identical files and instructions while each working in a chat of their own, the tool is a shared project. It requires a Team or Enterprise plan and is set up by selecting **Share** in the open project. One setting conflicts with Claude Science in shared projects for now and should be switched off if it appears during creation: **Project coordinator**.